To check how a portfolio company is performing against its plan, a private-equity team can turn to a command in anthropics/financial-services, Anthropic's GitHub repository for financial-services workflows. The command has Claude look at KPIs (key performance indicators), variances and red flags, after first bringing in a dedicated skill. Its instruction reads:

```
Load the `portfolio-monitoring` skill and analyze a portfolio company's performance against plan — KPIs, variances, and red flags.
```

This is the `portfolio` command of the private-equity vertical plugin, summarized as "Review portfolio company performance" and stored at `plugins/vertical-plugins/private-equity/commands/portfolio.md`.